Codebase migrations, bug backlogs and features that keep slipping off the schedule are jobs engineering teams tend to put off. An AI system that handles them for clients spanning high-growth startups and Fortune 500 companies must produce reliable, production-ready code, because a quietly added bug causes trouble later. That is the role of Devin, the autonomous AI software engineer that Cognition created in early 2024.